Part I of the builder brief exercise in Claude Academy's "AI Fluency for builders" course is a written self-reflection, done before opening any AI tool. A builder brief is a reusable context document given to AI at the start of a project. The learner writes down what they are building or planning to build, naming the product, the users and the problem it solves. They also record their role and what they are personally responsible for shipping, along with where they already use AI, where they have avoided it and why.